A freelance web designer has finished a portfolio site for a photographer, who now wants the image cards to move a little when a visitor points at them. The designer does not want to rebuild the layout or write the code by hand.

Figma built Claude into two products that turn ideas into code-backed software, according to Anthropic's case study on the company. The first fits this job: in Figma Sites, designers add interactivity to existing website designs by selecting elements and typing a natural language prompt, such as "add a hover effect that tilts when my mouse is over it." Claude generates the code while preserving the details of the original design. The second product, Figma Make, goes further and creates whole interactive prototypes or apps from descriptions or existing Figma designs.